**API permissions on `user` plugins**

`user` in a plugin's `owner.type` limits what the Claude Enterprise Plugins API may do with that plugin, which lives in one member's personal marketplace. Reading its details and downloading its files work. Deleting works when the marketplace's source is `manual` (uploaded, not synchronized from Git). Uploading a version or choosing the served version, the one members receive, returns `403`. The served version is the owner's decision alone, made in claude.ai.